**How fast must a business answer a California consumer privacy request, per the compliance-check skill in Anthropic's legal plugin?**

There are two deadlines, counted in different kinds of days. According to the `compliance-check` skill in the Legal Productivity Plugin, a request under the CCPA/CPRA (California Consumer Privacy Act / California Privacy Rights Act) must be acknowledged within 10 business days. The substantive response is due within 45 calendar days, and that period is extendable by 45 days with notice. The acknowledgment of receipt uses business days, while the substantive answer uses calendar days. The skill does not provide legal advice and says always to verify current requirements with authoritative sources, since they change frequently.